To replan after a failure, Claude needs to see which desktop actions worked, which one broke and which were skipped. Imagine a batch (several `tool_use` blocks in one response) from `computer_toolset_20260801` whose opening `left_click` fails. The application describes the problem in text for that click. The `type` and `screenshot` after it each receive exactly `Not executed: an earlier computer action in this turn failed.`, wording specific to computer use, since the browser use tool uses different halt text. Had any action succeeded first, it would keep its normal result. Failed and skipped results alike are flagged with `is_error: true`.